A plugin marketplace in Claude Code is a shared source that plugins resolve through. For a team, adding a private marketplace once is the better approach:

```
/plugin marketplace add your-org/claude-plugins
```

Here `your-org/claude-plugins` is an example, and the marketplace can be called anything. After it has been added, every later install resolves through it. Discovery, version tracking and updates then live in one place rather than being scattered across each person's laptop.